**A network check to make before enabling Cowork**

Before turning on Claude Cowork, a Team or Enterprise organization should open **Organization settings > Capabilities** and look at the network access settings under **Code execution**, because Cowork follows them. Web fetch, web search, and MCPs, including Claude in Chrome, sit outside those settings, so a restriction made there does not govern them. The settings in question are the organization's network egress permissions.